The Claude API rejects badly formed end-customer IDs with a `400`, and that behavior doubles as a delivery check. On each code path, run an identical request twice, once with `not-a-profile` and once with a real `uprof_` value. Success on the bad value means the ID isn't being read on that path. A `400` for the bad value plus success for the real one confirms that the API reads the user profile ID there.